The budget spreadsheet for a used car marketplace assumes a fixed token count per listing. Sellers upload a description and photos, and Claude Opus 4.1 reports where each dent appears so that the site can draw a circle there. Finance has noticed that Claude Opus 5.6 costs less per token and wants to book the savings.

That figure needs remeasuring first. The same text can take more tokens on Claude Opus 5.6 than on Claude Opus 4.1. For code coming from Claude Opus 4.6, 4.5 or 4.1, the migration checklist says to allow for higher token counts in both limits and estimates.

Because the marketplace sends images, a second step applies for those same three starting models: recheck costs and coordinates. The team runs sample listings through `claude-opus-5-6`, updates the per-listing estimate, and verifies that the circles still land on the dents.